Both of Claude's OpenTelemetry options, SDK tracing by the Anthropic SDK and API tracing by the Claude API, share a common core of four items:

- Messages API requests
- Message Batches API requests
- Sessions API requests
- Token usage

Each item is visible with SDK tracing alone, with API tracing alone, and with the two running together.